# Worked example: tracing one plugin under the HIPAA configuration

An Owner of a HIPAA-ready Claude Enterprise organization gets a request from a member who keeps a plugin on her laptop. The HIPAA configuration is applied to Claude Code (local mode) and Claude Cowork (local mode), the Skills setting is off, and Cowork events go to the organization's monitoring tools through OpenTelemetry. The member wants the plugin in Cowork.

**Where it runs today.** Locally stored skills and plugins are available in the terminal and the Code tab unless managed settings turn them off, so the plugin may already be in use there. Cowork won't have it until an Owner turns on Skills in the "Policy" tab of Organization settings > Plugins & skills.

**Whether it has been checked.** Security scanning for skills and plugins isn't available under the configuration. If the Owner decides to provide this plugin to other members, the organization reviews it first.

**What else the switch affects.** Turning on Skills also enables Claude's suggestions of skills and plugins. Suggestions of connectors to add stay unavailable either way.

**What Anthropic's Business Associate Agreement (BAA) covers.** The plugin is uncovered in the terminal, the Code tab and Cowork alike, and the suggestions are uncovered too.

**What the telemetry carries.** By default, Cowork's OpenTelemetry events contain session content, which the organization can leave out. The export is available but outside the BAA, and responsibility for the exported data rests with the organization.